Investigating a potential issue or studying usage patterns requires activity history, so Anthropic recommends that users of Claude in Amazon Bedrock keep a rolling window of 30 days or more of activity logs. The service sends its logs to both CloudTrail and CloudWatch. For questions about how data is handled and retained, the governing party is Amazon Bedrock.